**Okay, so I've hit Revoke on the connect token that a contractor copied from our Claude Enterprise MCP tunnel. I'd love to tell my team that traffic is back to normal. Can that person still interfere?**

For a short time, yes, if a connection was already open with that token. Revoking stops new connections, but the open ones end within about 5 minutes, or within 1 hour during an outage of Anthropic's token check. Until they end, the token's holder can take requests meant for your MCP servers, and those requests can fail. The token alone doesn't let the holder read them.

Hold the all-clear for another reason too: each of your clusters or hosts that used the revoked connect token disconnects until you deploy a new one to it.